A property management firm automates data entry in an old desktop program by letting Claude operate the screen, a feature called computer use. Its Claude Opus 5 code calls `client.beta.messages.create` with `betas=["computer-use-2025-11-24"]` and a `computer_20251124` tool that sets `name`, `display_width_px`, and `display_height_px`. The developer wants the equivalent request for Claude Opus 5.6.

Claude Opus 5.6 rejects that earlier tool version with a 400 error and uses the `computer_toolset_20260801` toolset. The earlier version's beta header is dropped, and the toolset entry carries no `name` and no display dimensions. On the Claude API, the Python request becomes:

```python
client.messages.create(
    model="claude-opus-5-6",
    max_tokens=4096,
    tools=[{"type": "computer_toolset_20260801"}],
    messages=[{"role": "user", "content": "Open the tenant list."}],
)
```

The declaration is only the first step. The agent loop also needs changes, including handling every `tool_use` block in a turn.